Claude Tag access is defined by credentials and repositories set at three levels, each inheriting the permissions and memory of the one above. Organization-wide access applies everywhere Claude Tag is installed. Workspace access applies to every public channel inside a Slack workspace. Private channel access adds extra credentials or repositories to what the workspace already grants. Claude Tag is the Slack integration in beta for Team and Enterprise plans.